Lowering the effort level does not make Claude Sonnet 5.6 or Claude Opus 5.6 accept a request that disables thinking or caps it with a token budget, and moving the call to Amazon Bedrock does not help either. Both models return a 400 for `thinking: {type: "disabled"}` and for `thinking: {type: "enabled", budget_tokens: N}` at all effort levels. Code carried over from Claude Sonnet 5.5 has one more value to remove: its off setting, `thinking: {type: "between_tools"}`, is also a 400 on these two models.